When an agent in Claude Managed Agents (beta) has the repo cloned but cannot push its commits, the scope of its fine-grained GitHub token is worth checking. Clone-only access corresponds to `Contents: Read`. Pushing changes and creating pull requests correspond to `Contents: Read and write`, the level to select for the `authorization_token` of the `github_repository` resource. For pull requests, the agent must also have access to the GitHub MCP server.